**Q: Greenfield project, Claude Messages API. The model we picked works with either thinking mode, so does it matter which one we standardize on?**

It does matter, and the choice is adaptive thinking. The two modes are adaptive thinking (type `"adaptive"`) and extended thinking (type `"enabled"` with a `budget_tokens` value you set per request). Whenever a Claude model accepts both, use adaptive thinking.

You still keep control over how deeply Claude reasons and what that costs: on those models, adjust the effort setting instead of a token budget. Extended thinking is deprecated, and Claude 4.7 and later models reject it with a 400 error, so new code built on `budget_tokens` would have to change when you move to one of those models.